Connecting a Gmail or Microsoft 365 mailbox is not enough for Anthropic's Small Business plugin to regard it as the owner's. The address has to match the business context (business name, website domain), or the owner has to name the account. Mailboxes get this treatment because the plugin's shared `tenant-scope.md` file classes them as document stores, alongside Google Drive, M365, Notion and Dropbox, none of which is the owner's by default.